**Can I save the admin token once and reuse it for every run?**

*My plan: paste an `org:admin` access token into our automation's secrets, then attach our Amazon S3 bucket to new workspaces over the coming months. Any catch?*

The catch is the token's lifetime. The `org:admin` access token that authenticates Admin API requests for Enterprise Frontier Safeguards (EFS, beta) customer-owned storage is short-lived, so a value stored once won't carry you through months of runs. Build the job so that a 401 error leads it to get a new token. The replacement needs the same `org:admin` scope and must belong to an account with the admin role. Switching tools doesn't avoid the expiry: cURL, the `ant` CLI, and the Anthropic SDKs all rely on this token, and a 401 calls for a fresh one in each.